A product manager named Devon is about to pass a checkout redesign to engineering. He worries that the pale gray text is hard to read and that the buttons are too small for a thumb, but he can't remember any command for checking. With the Design plugin from Anthropic's knowledge-work-plugins repository, ordinary wording is enough to bring in the accessibility-review skill, which runs a WCAG 2.1 AA accessibility audit on a design or page.

The skill's description names trigger phrases: "audit accessibility", "check a11y" and "is this accessible?". It also applies when a design is being reviewed before handoff for color contrast, keyboard navigation, touch target size or screen reader behavior. Devon's two worries are color contrast and touch target size, and his review comes before handoff, so his request fits. He could simply ask Claude "is this accessible?" about the redesign.